**Reviewing and removing organization plugins from TypeScript**

Cleaning up an organization's plugins with the Anthropic TypeScript SDK involves two requests. Seeing what exists is a GET to /v1/organizations/plugins, answered with a `PluginsPageCursor`. Removing an unwanted plugin is a DELETE to /v1/organizations/plugins/{plugin_id}, answered with a `DeletedPlugin`. The first request is wrapped by `client.organization.plugins.list`, which accepts a params object, and the second by `client.organization.plugins.delete`, which accepts only the plugin's ID.

```ts
const existing = await client.organization.plugins.list({ ...params });
const removed = await client.organization.plugins.delete(pluginID);
```